**If our KMS key breaks, only the EFS-covered models stop working, right?**

No, the effect is broader. On Claude Models on Google Cloud (Google managed), a platform using Enterprise Frontier Safeguards (EFS, in beta) can register its own encryption key. Should that key become unavailable, the end customers who use it can have their requests to any Claude model refused, not just the models that EFS covers. Refusals can begin within about an hour and last until the key works again. Disabling the key on purpose, to cut off access to the encrypted records, stops those customers' requests too. An unavailable bucket behaves differently: it has a grace period of up to 24 hours, and its refusals apply to EFS-covered models.